**Q: Our Amazon Bedrock integration needs Claude Fable 5.2. What ID and endpoint do I use? I only know the Claude API name.**

On Bedrock, send an inference profile ID such as `global.anthropic.claude-fable-5-2`, and direct the request to the `bedrock-runtime` endpoint. No other Bedrock endpoint serves Claude Fable 5.2.

Bedrock is the sole exception to the naming. On every other platform, including the Claude API, the ID is `claude-fable-5-2`, which replaces `claude-fable-5-1`. In Python, the values compare as follows:

```python
model = "claude-fable-5-1"  # Before
model = "claude-fable-5-2"  # After, every platform except Amazon Bedrock
model = "global.anthropic.claude-fable-5-2"  # Amazon Bedrock example
```